**Worked example: adding the purchasing playbook**

A contracts team uses the commercial-legal plugin from Anthropic's anthropics/claude-for-legal repository. During setup with the cold-start-interview skill, the team picked "both" when asked about playbook sides and built the sales side. Now it wants the purchasing side. The playbook is the part of the team practice profile, stored at `~/.claude/plugins/config/claude-for-legal/commercial-legal/CLAUDE.md`, that holds the team's contract positions.

The skill chooses its path from the state of that file. A missing file starts the interview. A `<!-- SETUP PAUSED AT: -->` comment brings an offer to resume there. Leftover `[PLACEHOLDER]` or `[Your Company Name]` markers with no pause comment bring an offer to start fresh or resume. A populated file is skipped unless `--redo` or `--side <sales|purchasing>` is passed. To build only the missing side, the team runs:

```
/commercial-legal:cold-start-interview --side purchasing
```

With this flag the skill tells Claude to run only the playbook questions, calibrated to purchasing, and to write the answers under `### Purchasing-side playbook`. Practice setting, role, integrations, team details and the escalation matrix are side-agnostic, so none of them is asked again.

After the run, the `**Active side:**` marker in `## Playbook` is updated to match the populated sides. Sales and purchasing are now both filled in, so it reads `both`. With only one side populated, it would read `sales` or `purchasing`.

The flag has a second use. Should the team later want to rebuild its sales positions, `--side sales` rewrites `### Sales-side playbook` without disturbing the purchasing side.